Last quarter, the insights manager at a regional grocery chain commissioned a shopper study from Morning Consult. He now wants to read those findings next to broader data on brands and the economy, without treating them as two separate research jobs.

The Morning Consult plugin for Claude is described as handling both kinds of material. Users can ask questions across Morning Consult's syndicated data, which spans four areas: brand, audience, industry, and economic data. They can ask those questions alongside their own custom research, provided that the research was conducted with Morning Consult.

That condition fits the manager, because his shopper study was a Morning Consult project. After adding the plugin from its Claude Marketplace listing, he can pose a question that draws on his study and the syndicated data together.